**Curl reaches our LLM gateway over HTTPS, so the certificate must be fine for every tool. Why does Claude Code still say `SSL certificate verification failed`?**

A passing curl test doesn't carry over, because Claude Code's runtime isn't necessarily trusting the certificate authority that `curl` uses. When the two differ, Claude Code reports TLS errors like the one you see, or `Self-signed certificate detected`. This mismatch is common behind corporate proxies that perform TLS inspection.

Point Claude Code at the CA bundle by setting `NODE_EXTRA_CA_CERTS` to its path, replacing the placeholder below with your real file:

```bash
export NODE_EXTRA_CA_CERTS=/path/to/ca-bundle.pem
```